A contractor pasted a service key into a setup script late at night and now suspects a typo. The request succeeded, so he wonders whether that proves the key is good, or whether he can read it back to compare.

Neither is possible with the beta Claude Tag API. Create Bundle Credential, which adds a credential to a Bundle, does not try the secret against the service, so success says nothing about whether the key works. No response returns the secret either.

The read endpoints follow the same rule:

```
GET /v1/organizations/claude_tag/bundles/{bundle_id}/credentials
GET /v1/organizations/claude_tag/bundles/{bundle_id}/credentials/{credential_id}
```

List Bundle Credentials, the first, shows the credentials a Bundle holds, newest first by `created_at`. Get Bundle Credential, the second, shows one. Both let him confirm that the credential exists, and both leave the secret out.